A project manager wants to measure how many questions her team's translation guidelines left open during a trial port. She is looking for a real count to compare against.

Anthropic's code-migration-kit-with-claude-code preserves one in run1-toml, its first dogfood run, which ported toml 0.10.2's `encoder.py` from Python to TypeScript. Translation A, the version that followed the rulebook, contained SILENCE markers, each flagging a question that the guidance had not answered. The run's difference report confirmed 9 SILENCE markers, at lines 49, 59, 73, 82, 95, 182, 355, 472 and 505. Grep hits at lines 218 and 293 were only cross-references.

The 9 markers encoded 8 distinct unanswered questions, because the ValueError question appeared twice. The report verified all 8 as genuine silences in the rulebook or inventory. The manager can likewise count distinct questions separately from markers.